Tomás copies the address of Zoom's meeting server from the Zoom plugin for Claude and tries to guess the address for documents by changing one word in the path. A teammate tells him to look it up, because more than the path changes.

The plugin's `zoom-mcp` skill lists the endpoints of the dedicated Zoom Docs MCP server, `zoom-docs-mcp`:

```text
Streamable HTTP (recommended)  https://mcp.zoom.us/mcp/docs/streamable
SSE (fallback)                 https://mcp.zoom.us/mcp/docs/sse
```

The host is `mcp.zoom.us`, not the `mcp-us.zoom.us` host that the main Zoom MCP server uses, and the path contains `docs` in place of `zoom`. Streamable HTTP is the recommended transport for Docs, and SSE is the fallback, so Tomás starts with `https://mcp.zoom.us/mcp/docs/streamable`.